**Q: Someone in a design review said "just use a vault" for our Claude agent. I nodded, but what is a vault actually for?**

It's for authentication. In Claude Managed Agents, which is in beta, vaults let a developer register per-user credentials when creating sessions. Two details define the feature: the credentials are per user, and session creation is the point at which vaults come into play.

Reach for vaults when your question is how a session gets a particular user's credentials. Other needs map to other Managed Agents features. Giving the agent documents to read means uploading files and mounting them in the sandbox. Telling it what the finished result should look like means defining an outcome. The Managed Agents beta header is `managed-agents-2026-04-01`.